**How long did we have to fix the config forms that Claude Desktop deprecated in August 2026? And could we keep the warnings away from users?**

Everything deprecated in Claude Desktop v1.40609.0 (2026-08-27) was accepted until October 7, 2026, 12:00 PM Pacific Time. Two notices were scheduled ahead of that cut-off, and only one could be suppressed.

The first was an in-app warning shown to users from September 10, 2026. The boolean key `disableConfigDeprecationWarnings`, added in the same release, could hide it. In nested JSON its path is `appearance.disableConfigDeprecationWarnings`. The second was a final reminder in the 24 hours before the cut-off, and that key could not hide it.